# How to start with the Code Modernization plugin in Claude Code

**1. Install it.** The Code Modernization plugin needs Claude Code. From there, run:

```
/plugin install code-modernization@claude-plugins-official
```

**2. Pick a small pilot.** Some steps launch many agents at the same time, so a large system consumes real usage. The plugin's README recommends beginning with one module or one unit rather than the whole estate.

**3. State your goal.** Open a folder for the work and type:

```
/code-modernization:modernize
```

The command asks a couple of short questions about what you want, locates the code, records your answers once in `INTENT.md`, outlines the road ahead and hands you the exact first command. Later commands all read that file, so no question is repeated. If you are unsure of the goal, choose *Understand it first*, which gives you the assessment, the map, the business rules and a plan while rebuilding no code.

**4. Or drive the steps yourself.** Point the first command at your code, then follow the "next step" line printed at the end of each command:

```
/code-modernization:modernize-preflight <name> --source <path to your code>
/code-modernization:modernize-status <name>
```

Here `<name>` is a short label you choose, made of letters, digits, `-` and `_`. The `--source` option creates a link at `legacy/<name>` and copies nothing. The status command works at any time and reports your position and the next command.

**5. Read the report.** Every command refreshes `analysis/<name>/REPORT.html`, a single page of all findings so far that you can open or share. Your legacy code is never edited: commands write only to `analysis/<name>/` and `modernized/`, apart from a build check, which puts build output wherever your build normally does.